Telling which security risks are real, and then taking each one through to a tested fix, is the outcome one Claude marketplace plugin promises. Its listing puts it this way: "See which risks are real and drive each one to a tested fix." The plugin making that claim is AWS Continuum, which works from the user's coding agent.